An artifact shared to the open internet, viewable by anyone holding the link including anonymous viewers, shows up in the Compliance API as an audience entry of type `anyone_with_link`. Visibility limited to an explicit allowlist of users is typed `users`, and visibility to the owning organization is typed `organization`. GET `/v1/compliance/activities` returns these objects in the `audience` array of the `claude_artifact_sharing_updated` activity.

```json
"audience": [{"type": "anyone_with_link"}]
```